Claude determines when a skill is needed based on the user's request, so it needs a way to tell which situations a custom skill (a user-created package that teaches Claude a workflow) is meant for. Authors supply that information in clear, specific wording about when the skill should be used. Anthropic lists this among its best practices for skills in Claude, and the place for that wording is the skill's description field.